A newly created cloud scheduled task in Claude Code can end up with connectors its creator never requested. Since Claude Code 2.1.317 (November 3, 2026), the user is told when that happens and is given the way to take those connectors off. The warning was added to the `/schedule` command.